**Ideas for our planning doc trickle in all month from different people and places. Is there a sensible way to use Claude Tag for that, rather than one big thread at the end?**

Keep a capture channel: a single Slack channel where you forward messages and ideas as you find them. Planning inputs tend to arrive over a month and not in one sitting, so you collect first and ask Claude Tag for a synthesis only when you need the document. At that point, post in the channel:

```text
@Claude go through everything posted in this channel this month and synthesize it into an outline for the planning doc.
```

Claude reads what was posted and returns the planning outline in Slack. This works on Slack content alone, with no connection required.